**Q: Hi all! I'm watching my agent (Claude Agent SDK, TypeScript) search our claude.ai Project, and it keeps coming back with five results at most, even though plenty of docs match. Is five a hard cap?**

Five is only the default. The `Projects` tool works on the claude.ai Project attached to the session, and its `project_search` method queries that project's knowledge base with the text in `query`. The `n` field caps the number of hits, and it defaults to `5` when omitted. A call that allows more hits looks like this:

```json
{ "method": "project_search", "query": "onboarding checklist", "n": 10 }
```

To see which docs exist instead of searching, `project_info` returns the doc list.